**Using the new model's prompting guide for a managed agent**

The prompting guide for a new Claude model is the reference for revising an agent on Claude Managed Agents (beta) before switching it to that model. Use it to draft changes in three places: the agent's system prompt, its skills, and the messages you send. Three other things stay untouched. Managed Agents manages `max_tokens` (Java, PHP: `maxTokens`; C#, Go: `MaxTokens`), `thinking` (C#, Go: `Thinking`) and the conversation history, so a new model requires no edits to them.